A team that wants an amended contract checked against its playbook, the positions stored in `~/.claude/plugins/config/claude-for-legal/commercial-legal/CLAUDE.md`, needs the vendor-agreement-review skill in Anthropic's claude-for-legal commercial-legal plugin. Playbook comparison falls outside the neighboring skill that records how the contract changed over time, and so does drafting new amendments. That neighboring skill, amendment-history, keeps to a purely historical role.